**Q: We have years of old photos sitting around. From what I gather, Wedia's Claude integration only helps with new uploads, so a backlog would still be manual. Correct?**

A: That's mistaken. Wedia's Claude-powered digital asset management system also enables rapid ingestion of legacy image libraries, meaning existing collections that are brought into the platform. Anthropic's case study on Wedia Group gives a comparison: what previously took 6 months of manual work could be completed in 2 weeks. It doesn't state the size of library behind that comparison. The legacy result is reported alongside Wedia's capacity for new material, which the case study puts at 20,000-30,000 new client images per month.